**Polling by time window or tracking a cursor for the Claude Compliance API Activity Feed: how do I pick?**

Match the pattern to how your pipeline runs.

Window polling bounds each request with `created_at.gte` and `created_at.lt`. Pick it when the job runs on a fixed schedule, you prefer stateless workers, and replayed or overlapping windows are acceptable downstream.

Cursor-driven incremental reads save a cursor from one response and pass it on the next request. Pick them when you want the lowest latency between an activity occurring and its ingestion, you'd rather not re-read pages you already drained, and you have somewhere durable to keep the cursor between runs. Without that durable storage, one of the conditions for the cursor pattern is missing.